A record label's catalog agent owes Claude two answers. Code that Claude wrote has just called `lookup_track`, and a slow audio fingerprint scan that Claude called directly earlier has completed. The developer's first idea is to queue the scan's outcome until the code is done.

The queue isn't needed on the Claude Messages API. The lookup is a programmatic tool call, identified by a `caller` field that names code execution, and it must get a final result. The scan is an async tool call that was first answered with `status: "running"`. Its outcome, called a late result, can travel in the same `user` message:

```json
{
  "role": "user",
  "content": [
    { "type": "tool_result", "tool_use_id": "toolu_07", "content": "Track 41: released 2019" },
    { "type": "tool_result", "tool_use_id": "toolu_03", "content": "Scan finished: 6 duplicates" }
  ]
}
```

While Claude's code is unfinished, this message can't include anything other than `tool_result` blocks.